**Paying for a subscription, rejected anyway**

Lucía, a graduate student, subscribes to a paid Claude plan, yet Claude Code keeps answering with `API Error: Request rejected (429)`. Months ago she exported a key in her shell profile for a class project and forgot about it.

The 429 error means her API provider, gateway, or proxy is limiting requests, so it matters which account those requests go through. A stray `ANTHROPIC_API_KEY` in the environment can route Claude Code's requests through a low-tier key instead of the subscription.

To check, she runs this command in the session:

```text
/status
```

She then confirms that the active credential is the one she expects. If `/status` shows the old API key where she expected her subscription, the leftover environment variable explains which limits she has been running into.